Every time a small consultancy signs a new client, its operations manager dictates the same onboarding steps to her AI assistant, changing little more than the client's name. She would like to define the steps once and reuse them.

Templates in Saga — Project Tracker for AI Agents are made for repeated work like this. In the plugin, which is listed in the Claude marketplace, a template is a reusable set of tasks with variable substitution, so the parts that differ can be filled in on each use. Four tools manage templates:

```
template_create
template_list
template_apply
template_delete
```

The manager could have the onboarding steps saved with `template_create`, treating the client's name as a variable. For each new client, `template_apply` puts the set to use. `template_list` shows which templates exist, and `template_delete` removes one that is out of date.